**Q: What does Claude Code add inside VS Code, and how do I open it after installing? I sometimes use Cursor too.**

The Claude Code VS Code extension, identified as `anthropic.claude-code`, puts inline diffs, @-mentions, plan review, and conversation history directly in your editor. It can be installed in Cursor as well.

To install it, open the Extensions view with `Cmd+Shift+X` on Mac or `Ctrl+Shift+X` on Windows and Linux, then search for "Claude Code". Afterward, open the Command Palette (`Cmd+Shift+P` or `Ctrl+Shift+P`), type "Claude Code", and select **Open in New Tab**. Claude Code in VS Code works with a Claude subscription, and it also supports an Anthropic Console account and third-party providers.